An IT lead is about to hand a new AI coding tool to hundreds of developers and worries that many will give up during installation. Anthropic's advice in "The path to an AI-native SDLC" (December 17, 2026) is short: when rolling out Claude Code for the first time, make setup easy.

The article points to Stripe as its example. Stripe deployed Claude Code to 1,370 engineers with a zero-configuration setup that worked immediately on every developer's machine. The example supports the article's first prerequisite, which is that at least one team uses Claude Code on real work every week, so the build phase starts first. Following that advice, the IT lead would put his effort into the setup before launch, aiming for developers to have little or nothing to configure themselves.